**A progress bar that assumes one note per step**

For a newsroom's fact-checking tool, a developer built a bar that advances whenever Claude Opus 5.6 writes a line about which claim it is verifying next. The bar fills smoothly on short articles and stalls on long investigations, though the tool calls keep going.

Those lines are progress updates (beta on the Claude API), brief notes placed before a tool call, and they arrive at no fixed rate. Claude Opus 5.6 and the other supported models write fewer of them at higher effort and in long chains of tool calls. A tool call has at most 1 update before it, and Claude can skip any of them.

The bar should therefore count `tool_use` blocks and treat updates as optional captions. Where editors want more captions, the developer can request them in the system prompt or send a turn-scoped system message after several silent steps.